Editing content that precedes a `thinking` block does not produce one uniform outcome on the Claude API, because the result depends on the model. On preserved-thinking models, Claude Fable 5.1 and Claude Haiku 5.5 among them, the API compares the resent system prompt, tools and earlier messages with the record in the block's `signature`. This comparison is the prefix check. A developer investigating it should look up two identifiers, `prefix_mismatch_behavior` and `input_transformations`, along with the result for the specific model in use.